A QA engineer, Benedikt, tested a consent dialog by answering the same request from two browser tabs. Both send calls returned an answer event, yet the session's history showed only one, and he filed it as a bug.

This is how Claude Managed Agents (beta) on Amazon Bedrock behaves. A `user.mcp_elicitation_response` event answers an `agent.mcp_elicitation`, the event in which an MCP server asks the person who created the session to sign in or give consent. The service returns the answer event (`BetaManagedAgentsBedrockUserMCPElicitationResponseEvent`) in two places with different rules:

- The response to a send-events request includes the event for every answer, whether or not the service applied it.
- The event list contains only the answer that the service applied.

Seeing the event in a send response therefore doesn't show that it took effect. Benedikt's test should check the event list to learn which answer counted.